**Where the plugin configuration pattern is documented**

A developer who needs a place to store a Claude Code plugin's configuration can use a file named `.claude/plugin-name.local.md`, which holds YAML frontmatter followed by markdown content. Anthropic documents that approach in the anthropics/claude-plugins-official repository on GitHub. Of the seven skills that make up the repository's plugin-dev toolkit, the one covering this file pattern is called `plugin-settings`, and its version is 0.1.0.